**We only build a dashboard of today's Security posture results. Do we still need the daily reconciliation?**

No. If your integration only reports current results from the Compliance API's Security posture endpoint, you can skip it.

The daily check is for teams that store attestation activities from the Activity Feed in a security information and event management (SIEM) system. It compares those stored activities with what the endpoint returns now. Each source has a gap: the Activity Feed can deliver an activity late, and the endpoint keeps no history. As a result, either one can show a change that the other does not. Comparing them once a day finds what your SIEM store lacks.